"Get help" is the option in the Claude Console that lets a user contact Anthropic's Support team. Reaching it takes two clicks: first your initials, shown in the lower left corner of your Claude Console account, and then "Get help." It can be used when you need further assistance with a problem such as a Claude API connection error.